**For a test plan:** I'm writing negative tests for our wrapper around the Claude Compliance API's cloud session list. Which sort-related mistakes should I expect it to reject, and with what status?

**Answer:** `GET /v1/compliance/apps/sessions/remote` returns a 400 with type `invalid_request_error` in three ordering cases:

1. A filter that the `order_by` value does not allow. One example is `user_ids[]` with `order_by=updated_at`, which permits only `organization_ids[]` beside its time bound. Another is an `updated_at` filter without `order_by=updated_at`.
2. `order_by=updated_at` sent with neither `updated_at.gte` nor `updated_at.gt`.
3. `order_by=updated_at` with a first-page bound more than 30 days ago.

Assert on the status code and `error.type`. The message strings might be reworded over time.